**Questions and answers on ad metrics in the ad-manager skill**

*What does the skill's data guidance cover?*
The ad-manager skill belongs to Anthropic's Small Business plugin in the anthropics/knowledge-work-plugins GitHub repository. Its data sources reference explains the origin of ad numbers, ways to obtain them with no connector, and reconciliation of platform figures with figures from a CRM (customer relationship management system).

*Which ad platform connects natively?*
TikTok Ads does, via the TikTok MCP. Spend, impressions, clicks, results and cost per result are available by campaign, ad group and ad. Canva is also available, for producing creative assets from a written brief.

*How do those metrics appear in a CSV export?*
The labels depend on platform and export settings, so Claude is told to map them. `Cost`, `Total spent` and `Amount spent (USD)` are names for spend. `Impr.` and `Impressions` mean impressions. Clicks show up as `Clicks`, `Link clicks` or `Clicks (all)`, and results as `Conversions`, `Leads`, `Purchases` or `Results`. Cost per result reads `Cost / conv.` or `Cost per result`, or can be computed. The date range is usually in a header row above the table, not in a column.

*Why do platforms count more conversions?*
The skill cites view-through conversions (the person saw the ad, did not click, bought later), cross-device attribution invisible to the CRM, attribution windows that are often 7 days after a click and 1 day after a view, and multiple platforms claiming the same conversion.

*Why does the CRM count fewer?*
Hand-created records leave the source field blank, walk-ins and phone calls have no digital source, and some form fills never become records. The skill says the totals will never match and treats the gap as information, not an error.